**Total beginner here. A tutorial on adding search to my Claude project says to use Voyage AI embeddings. What do I sign up for, and what do I click?**

You need a MongoDB Atlas account. Voyage AI is a third-party embeddings provider from MongoDB, and the credential for its models is called a model API key, which you generate inside Atlas.

1. Sign up for Atlas, or log in if you already have an account.
2. Open your Atlas project and select **AI Model APIs** in the navigation bar.
3. Click **Create model API key**.
4. Give the key a name.
5. Click **Create**.

For convenience, put the result in an environment variable:

```bash
export VOYAGE_API_KEY="<your model API key>"
```

MongoDB's Voyage AI quick start has more detail.